When you pick a name for a Claude Code plugin marketplace, four words are unavailable. Claude Code already uses them after the `@` in plugin ids to mark plugins that didn't come from a marketplace: session-only plugins, plugins saved under a skills directory, plugins turned on for a claude.ai account, and plugins built into Claude Code. In that order, the reserved names are `inline`, `skills-dir`, `synced`, and `builtin`.